Before a board meeting, a bicycle-parts founder named Tomás wonders what a competitor write-up will contain once it gets past the summary and the profiles of each rival. If he runs `/competitive-brief` from the marketing plugin in Anthropic's knowledge-work-plugins repository, the brief follows a fixed outline. It opens with an executive summary (section 1) and competitor profiles (section 2), and then five more sections follow:

3. Messaging Comparison Matrix, a table of how each company presents itself
4. Content Gap Analysis, on topics, formats and keywords
5. Opportunities
6. Threats
7. Recommended Actions

The order moves from comparison to conclusions, and the recommendations at the end are based on the analysis before them. Tomás needs to supply at least one competitor name, which is the skill's only required input. Details about his own company are optional but recommended.